"How do I set up authentication with SSO and then customize the user profile page?" is a compound question, and answering it means splitting it up, drawing on several documentation sections and replying step by step. Anthropic's case study gives it as an example of what the assistant then included on every Mintlify documentation site could handle. That assistant, built on Claude Opus 4.5, worked from documentation, code examples and live API schemas, relying on tool use to fetch the schemas so that answers matched each customer's product as it currently stood.